**After a bug slips through review**

Suppose a bug gets past review, and a developer wants to know how well Claude Code's `/code-review` command does on that codebase. This is the example occasion Anthropic names for measuring `/code-review` against one's own code. The tool for that measurement is a second Claude Code command, in beta as of December 14, 2026, called `/eval-builder`.